A shipping startup generates daily spreadsheets through the Claude API. Its developer bundled a script with the reusable report instructions, and the script calls a carrier's tracking service for parcel status. It worked on her machine, yet in production it never gets a response.

The bundle is an Agent Skill, a package of instructions and optional scripts that Claude uses when relevant. On the Claude API, Agent Skills have no network access: they cannot make external API calls or access the internet. Retrying the call from the script will not help. She should remove the tracking call from the Skill and design the Skill to work offline. Her local result is no guide, because surfaces differ. In Claude Code, for example, a Skill has the same network access as any other program on the computer.